**Anatomy of a cached prefix in the Claude Messages API**

A prefix is the opening stretch of a prompt, and prompt caching works by letting the Claude API resume from one. The prefix is assembled in a fixed order: `tools`, then `system`, then `messages`. Its end is set by a cache breakpoint, the block designated with `cache_control`, and that block is itself part of what gets cached. A breakpoint on a block inside `messages` therefore covers the tool definitions, the system prompt and the messages up to and including the marked block.

Two placements of `cache_control` are possible. Written once at the top level of the request, the field turns on automatic caching and the system chooses the last cacheable block. Written on individual content blocks, it creates explicit breakpoints, which give the developer fine-grained control over exactly what is cached.

Whichever placement is used, the system begins by checking whether a recent query cached the prefix up to the breakpoint. If it did, the cached version is used, and both processing time and cost fall. If it did not, the full prompt is processed, and the prefix is cached once the response starts.

This mechanism rewards prompts with consistent elements. Four workloads benefit especially:

- Prompts with many examples, such as a classifier that shows labeled samples before each new item.
- Large amounts of context or background information, such as a product manual that precedes every question.
- Repetitive tasks with consistent instructions, such as tagging thousands of reviews by one rubric.
- Long multi-turn conversations, where earlier turns are sent again with each new message.